A developer at a publishing house is building a tool that will work with the documents her editors keep in Zoom, and she wants to see every document permission before choosing any. Those permissions are OAuth scopes, named strings that define what an app may do. The Zoom plugin for Claude keeps a list of Zoom's classic scopes in `partner-built/zoom-plugin/skills/oauth/references/classic-scopes.md` in the `anthropics/knowledge-work-plugins` repository. Its Docs category has ten entries:

```
docs:delete
docs:delete:admin
docs:read:admin
docs:write:admin
docs_file_uploads:write
docs_file_uploads:write:admin
docs_import:read
docs_import:read:admin
docs_import:write
docs_import:write:admin
```

The delete, file upload and import scopes each appear in a plain form and an `:admin` form. The general read and write scopes are listed only as `docs:read:admin` and `docs:write:admin`.